Swapping a built-in tool for your own version, or adding a new one such as an inventory lookup, goes beyond the default behavior of `EnvironmentWorker` in a self-hosted Claude Managed Agents environment. The route starts with `AgentToolContext(workdir=, client=, session_id=)`, which feeds `beta_agent_toolset(env)` (also spelled `betaAgentToolset(env)`). If the custom tool is going to be set to `auto` or `always_ask`, the SDK serving it must be upgraded first. The resulting tools are finally handed to the lower-level `tool_runner()`.